# Service account membership in Claude API workspaces

On the Claude API, a service account is identified by a tagged ID beginning with `svac_`, and a workspace by a tagged ID beginning with `wrkspc_`. A membership links the two and records the role that the service account holds in that workspace.

The operation named Add Workspace To Service Account creates such a link:

```
POST /v1/organizations/service_accounts/{service_account_id}/workspaces
```

Its inputs arrive in three places. The path carries `service_account_id`, a string that says which service account is being added. The headers may carry `anthropic-version`, which is optional. The request body holds two parameters: `workspace_id`, the tagged ID of the destination workspace, and `workspace_role`, the role that the service account receives there.

A second route reaches the same outcome. `POST /workspaces/{workspace_id}/service_accounts` starts from the workspace, while Add Workspace To Service Account starts from the service account. The two are mirrors of each other, and the membership they create is the same.

A successful call to Add Workspace To Service Account returns a `ServiceAccountWorkspaceMember` object describing the membership. Its `type` field is `"service_account_workspace_member"`. The object repeats the two parties as `service_account_id` (`svac_...`) and `workspace_id` (`wrkspc_...`), reports the role as `workspace_role`, and adds two more fields, `created_by_actor_id` and `implicit`.

Callers need an OAuth access token with the `org:admin` scope to use the endpoint, and an Admin API key is not accepted in its place.